A typical organization-wide Claude rollout runs in three phases: Phase 1 is Pilot, Phase 2 is Expansion, and Phase 3 is Scale and Monitor. All three assume that the Setup and Configuration steps from the Claude Enterprise Administrator Guide are already complete. Claude Academy's playbook presents the sequence as typical and tells each organization to adapt the pace to its own situation.